Taking over message history means that a tool runner stops appending the current turn and leaves the conversation's validity to your code. In the Claude API's Ruby SDK, where the tool runner is in beta, this depends on both location and action. The location must be the inside of an `each_message` or `each_streaming` block. The action is either reassigning `runner.params[:messages]` or calling `feed_messages`. To add a follow-up without triggering a takeover, step the runner with `next_message` and call `feed_messages` between the steps.